**Ash Gupta's finance automation at Advantage Solutions**

Ash Gupta, Director of Financial Planning and Analysis at Advantage Solutions, used Claude to automate the assembly of forecast slides, commentary and validation. Anthropic's case study reports that this compressed a recurring weekly workload of about 10 hours to under 30 minutes. "Claude took all of that off our plate," Gupta said, adding that finance is now doing what it is supposed to do: "finding the insight and driving the decision."